Elena's documentation agent has a long system prompt and a detailed CLAUDE.md file of project instructions. She calculates that this material goes out again on every turn and adds a ticket to build some reuse layer so she stops paying full price for it.

She can close the ticket. The Claude Agent SDK, in both Python and TypeScript, automatically applies prompt caching to content that stays the same across turns: the system prompt, the tool definitions and CLAUDE.md. This lowers cost and latency for repeated prefixes, meaning the unchanged opening part of successive requests.

The cached material is still part of the context window, the total information available to Claude in the session. Reuse across separate sessions is a different matter, because a custom system prompt or `append` text affects it.